**Pairing tool outputs with the calls that produced them**

A QA engineer named Tomasz renders session transcripts from Claude Managed Agents. He matches each tool output to whichever call appeared just before it and isn't sure the pairs are right.

An explicit link exists. In the Claude API's beta List Events endpoint (`GET /v1/sessions/{session_id}/events`), the outcome of running a built-in agent tool is an `agent.tool_result` event, and its `tool_use_id` contains the `id` of the `agent.tool_use` event it answers. Joining on that value replaces his guess. In Python, over the parsed JSON response:

```python
events = response["data"]
calls = {e["id"]: e for e in events if e["type"] == "agent.tool_use"}
pairs = [(calls.get(e["tool_use_id"]), e)
         for e in events if e["type"] == "agent.tool_result"]
```

For MCP tools the field name differs: `agent.mcp_tool_result` points to its call through `mcp_tool_use_id`.